**Worked example: Ray's June order to Ferguson Supply**

The inventory-planner skill in Anthropic's Small Business plugin illustrates purchase order (PO) drafting with a June order for an owner named Ray, shown after approval. It is PO 2041 to Ferguson Supply, with delivery requested 6/12.

| Quantity | Item | Unit price | Extended price |
|---|---|---|---|
| 240 ea | Merv 11 filter 20x25x1 | USD 3.70 | USD 888.00 |
| 24 ea | 45/5 capacitor | USD 11.40 | USD 273.60 |
| 6 ea | contactor 2-pole 30A | USD 18.90 | USD 113.40 |

The subtotal is USD 1,275.00, with freight per usual terms.

The order covers a single vendor, in line with the skill's rule of one PO per vendor. The skill's standard contents for a full PO also include the date, ship-to and bill-to, a SKU on each line, expected freight and a total, and the owner's terms, payment method and contact. The requested delivery date is based on lead time. For the PO number, Claude is told to follow the owner's existing numbering if there is one, and to ask before beginning any new series.

The email to Ray's rep runs three sentences. It asks whether the filter price still holds and confirms the Thursday delivery, and it is held for Ray's approval before sending. Its length fits the skill's guidance that vendor emails stay short, covering the order or attached PO, the needed date (with a reason if tight), any question, and how the owner wants confirmation. Apologies for ordering, over-explaining and pleasantries the owner would not write are left out.